**The quickest route to Enterprise Frontier Safeguards seems to be emailing our account rep that our org has no PHI. We're on Legacy ZDR and have a BAA. Any reason not to?**

Don't send that email. When a company has both a Business Associate Agreement (BAA) with Anthropic and Legacy Zero Data Retention (ZDR), it must not confirm that its current organization is free of protected health information (PHI). The rule covers both channels: the Verification Portal and your Anthropic account team.

With that combination, Enterprise Frontier Safeguards (EFS, in beta) on Claude Platform on AWS belongs in a new organization. A new workspace inside the existing organization isn't the answer here. Leave the current organization without the no-PHI confirmation, which would rule out HIPAA readiness for it.